**Q: Our organization starts Claude Code on SSH hosts through a launcher that stays running. We're thinking of having it exit with 137 on some of its own failures. Would Claude Desktop mind?**

Choose another code for those failures, because 137 now has a specific meaning. Claude Desktop v18.19841.1 (2026-12-01) changed SSH sessions that run behind an organization's launcher that stays running. Once Claude Code is running, the app counts the launcher's exit code 137 as a kill of Claude Code. It then usually restarts Claude Code and continues the turn.

For that reason, the launcher shouldn't exit with 137 in any other situation.